"Fde App" is the name of the connector included in FDE App, a plugin in the Claude marketplace whose listing describes it as a Forward Deployed Engineer in the user's own Claude or Codex. The connector connects to fde.digitaloperationsinstitute.com. It appears first in the listing's "What's included" list, ahead of the plugin's other components.